**`enabled_events` and `url` in a create request**

`enabled_events` and `url` both carry rules when you create an organization webhook endpoint, a beta Claude API feature (header `webhooks-2026-10-07`). `enabled_events` must name one event type or more. `url` must use HTTPS on port 443 and a public domain name; an IP address isn't allowed. The URL also can't be shared by two enabled organization webhook endpoints in your organization. These values meet the rules:

```json
{
  "url": "https://example.com/anthropic-webhooks",
  "enabled_events": ["external_storage.failed"]
}
```